**I just added Glovo to Claude. Do I have to pick from a menu of categories, or can I simply type what I'm after? And is it only for groceries?**

You can simply type it. The Glovo listing in the Claude marketplace tells users to ask for what they need in their own words. It isn't limited to groceries either. The listing's example categories are skincare, gifts, clothes, electronics, pet supplies, supermarkets and flowers. So a request such as "I need flowers for my sister" or "find me food for my cat" fits the way Glovo in Claude is meant to be used. Those seven categories are given as examples of what Glovo says it can find in your city and deliver in minutes.